**How the Claude Office add-in finds a model without a models endpoint**

Claude for M365 can find a working model without asking an organization's LLM gateway for a list. The add-in has a model list built in, and it keeps sending test requests until one of those models answers. No request goes to `GET /v1/models` in this mode. The behavior applies when the add-in manifest selects the Bedrock or the Vertex format, with one of these lines:

```
gateway_api_format: bedrock
gateway_api_format: vertex
```